Match results for a youth soccer league sit under `/v1/data/`, and an experimental feed lives next door at `/v1/data-2`. The league's developer wants Claude's token sent for results but never for that feed.

The `path_prefixes` field of a Claude Tag credential controls which paths get the secret. It belongs to the Claude Tag API, which is in beta and open only to Claude Enterprise organizations. A prefix is matched as text, so the final slash matters:

- `/v1/data` matches every path starting with that text, `/v1/data-2` included.
- `/v1/data/` matches paths under `/v1/data/`, but not `/v1/data` itself.

The league needs `"path_prefixes": ["/v1/data/"]`, accepting that a call to exactly `/v1/data` won't match. Path prefixes don't replace the service's own permissions, so the developer should also limit what the token can do at the results service.